Section S2, "Client expectations and economics", is part of the solo path of `/cold-start-interview`, the setup skill in the litigation-legal plugin of Anthropic's claude-for-legal repository. It takes the place of what the in-house path calls risk calibration, reserve methodology and the settlement authority ladder. The skill's reasoning is that solo practitioners don't run reserves and don't escalate to a general counsel (GC), and that the same decisions show up for them as client-facing economics.